Seven month-end tasks wait on nothing else and can begin right away on T+1, the first business day after the month ends: posting intercompany transactions, preparing accounts payable accruals, amortizing prepaids, running fixed asset depreciation, processing or accruing payroll, retrieving the bank statement, and recording cash receipts and disbursements. They make up Level 1 of a five-level structure in which Levels 2 through 5 each require the preceding level to be finished. That structure is the dependency map in Anthropic's `close-management` skill, part of the finance plugin in knowledge-work-plugins.